An analyst at a manufacturer gives an AI system a short request for a complicated production report and gets back something thin. She wonders whether supplying more background material makes a measurable difference.

Anthropic's 2025 Economic Index, an analysis of over 3.5 million anonymized Claude conversations, found that complex tasks required disproportionately more context to execute well. Context here is the input provided with the request. The Index also found a stable relationship across tasks: every 1% increase in input context length was associated with a 0.38% increase in output quality and length. The finding is stated as an association. For a demanding job like hers, it points toward the amount of input material as something worth examining when the output falls short.